`GET /v1/compliance/apps/sessions/remote/{session_id}/messages` is the Compliance API route that returns one remote session's transcript to a Claude Enterprise organization. Remote sessions include those that run in the cloud in Anthropic-managed environments. The transcript consists of user prompts, assistant responses, tool calls, and tool results. It omits thinking blocks and images. Two further limits apply: some messages that Claude received do not appear, and a message with the `user` role was not necessarily written by a person.